**Ways to supply a document to Claude in C#**

*Does a PDF have to be base64-encoded to go to the Claude API from C#? Some of mine are at URLs and some of my documents are just text.*

Base64 is only one of five options. In Anthropic's C# SDK, a document goes into a message as a `DocumentBlockParam`, and its `Source` is a `DocumentBlockParamSource`, a union that accepts any one of these variants:

- `Base64PdfSource`
- `UrlPdfSource`
- `PlainTextSource`
- `ContentBlockSource`
- `FileDocumentSource`

For PDFs hosted at a URL, `UrlPdfSource` is the match, and `PlainTextSource` covers your text documents. The base64 variant looks like this:

```csharp
new DocumentBlockParam { Source = new Base64PdfSource { Data = base64String } }
```